Screenwriters upload full scripts to a feedback tool written for Claude Opus 4.1. The code that checks why a reply ended knows only the cases its authors planned for, and anything else lands in a generic "something went wrong" branch.

Those values are the Messages API's stop reasons. Code from Claude Opus 4.1 or earlier must start handling two of them on Claude Fable 5.2: `refusal` and `model_context_window_exceeded`. Each deserves its own branch, with a message the writer can act on.

The same migration group asks for two more jobs. Remove the `token-efficient-tools-2025-02-19` and `output-128k-2025-02-19` beta headers from requests. Then review the script-feedback prompts against Anthropic's prompting best practices. Because the groups stack, the steps for Claude Opus 4.5, 4.6 and 4.7 or earlier also apply to this tool.